**Q: `create-agent-runtime` says access denied on my ECR URI in the Long-Horizon Coding Agent demo. What permission is missing?**

The AgentCore execution role lacks read access to ECR. LEARNINGS.md in anthropics/riv2025-long-horizon-coding-agent-demo records that `create-agent-runtime` failed with this error:

```
ValidationException: Access denied while validating ECR URI
```

The role had no ECR read permissions, and the project's CDK stack does not add them automatically. The workaround is to add an inline policy to the execution role manually. It allows three ECR actions on resource `*`:

```json
{
  "Version": "2012-10-17",
  "Statement": [{
    "Effect": "Allow",
    "Action": [
      "ecr:GetAuthorizationToken",
      "ecr:BatchGetImage",
      "ecr:GetDownloadUrlForLayer"
    ],
    "Resource": "*"
  }]
}
```

Because the repository is archived and unmaintained, its README advises reviewing the IAM policies against your own threat model before deploying to any account that holds real workloads or data.